Migration to AWS, the Claude marketplace plugin for moving infrastructure from Google Cloud Platform to Amazon Web Services, keeps track of progress across sessions. It records that progress in timestamped migration directories. Because of this, its listing on claude.com says, a user can resume where they left off in the five-phase workflow of Discover, Clarify, Design, Estimate and Execute.